After reading several proposed key corrections, a busy operations manager types "Apply them all" and wonders how far that reaches. In the Claude for Manufacturing plugin, the `data-consolidate` skill settles it with the rule "A yes covers what was shown."

Each mismatch class, a category of records that failed to join, is presented with its rule, its count and its example rows before anything is applied. "Apply them all" then applies every class already shown with those details in this conversation, because the user has read each one.

Two limits apply. A class not yet shown is presented and asked about first, since a blanket yes never reaches a class nobody has read. Classes with no automatic fix, namely duplicate keys, orphans and genuine one-sided records, are never applied by any yes, because they are questions.